**PDF support is eligible, the Files API is not: how do both hold?**

*Confused beginner here. PDFs are supposedly fine for ZDR and HIPAA, yet file uploads aren't. Isn't a PDF a file?*

They are separate features of the Claude API. PDF support belongs to the Messages API (`/v1/messages`) and is eligible for zero data retention (Legacy ZDR and the beta Enterprise Frontier Safeguards ZDR) and for HIPAA readiness. The HIPAA eligibility applies to PDFs sent inline through the Messages API, not to PDFs passed through the Files API.

The Files API (`/v1/files`) retains each upload until you explicitly delete it or it reaches its configured expiration. It is eligible for neither ZDR nor HIPAA readiness, and you shouldn't rely on the API to block its use.